**Why a service account shows a membership that nobody granted**

An admin who lists a service account's workspaces through the Claude Admin API will see an entry for the organization's default workspace even though nobody added the account there. That entry is expected: all service accounts are implicit members of the default workspace with the role `workspace_user`, alongside whatever explicit roles they receive. The `implicit` flag marks it when listed with the Python SDK (`anthropic>=1.1.0`, `org:admin` OAuth credential required).

```python
for m in client.beta.organization.service_accounts.workspaces.list(service_account.id):
    if m.implicit:
        print(m.workspace_id, m.workspace_role)
```